**Frontmatter `name` and `description` in `SKILL.md`**

`SKILL.md` defines a skill inside a plugin, and the Claude Enterprise Plugins API checks its frontmatter on upload. The frontmatter must be valid YAML and must supply both `name` and `description`. XML tags such as `<example>` are not permitted in either value.

```yaml
---
name: summarize-changes
description: Summarizes the changes between two releases.
---
```

The requirement covers skills in the `skills/` folder and skills in any path that the manifest, `.claude-plugin/plugin.json`, lists under `skills`.